**Keeping your token endpoint limited to your own agents**

No console test verifies that an authorization server admits only your organization's agents, because Claude Tag's connection check skips token endpoints in federated agent access. Getting it right is up to the server's owner. The stricter option is an allowlist of your agents' complete subjects. The least you can do is pin `iss` together with `tenant`, or equivalently demand that each subject begin with the value the **Connect an authorization server** dialog labels **Subject prefix**.